Grace packages software for a hospital network's Windows laptops, and her installer template drops small tools into `C:\Program Files (x86)`. She is about to deploy the token script the developers need for their terminal work.

When Claude Code in the terminal is managed from the Enterprise Admin Console, it checks the **Helper script** (on the **Connection** page) and the **OTLP headers helper script** (on the **Telemetry & updates** page) before running them. On Windows, the script and any file that an argument names must sit under `C:\Program Files`; `C:\Program Files (x86)` doesn't count. Each file needs its full path, for example `C:\Program Files\Corp\cred-helper.exe`.

Location is the only thing Claude Code checks on Windows, so Grace leaves that folder's default permissions in place.